# Worked Example: Sorting Capabilities for an MCP Server

**Problem.** A team is building a Model Context Protocol (MCP) server so that Claude can work with its task-tracking product. The team lists five capabilities and must decide how the server exposes each one.

**Background.** An MCP server offers its capabilities to Claude as tools, resources, or prompts. Tools are actions Claude can perform, with search, create, and modify as typical cases. Resources are data Claude can access, such as files, documents, and records. Prompts are predefined interactions for specific tasks.

**Solution.**

| Capability | Form | Reason |
| - | - | - |
| Search tasks by keyword | Tool | Searching is an action Claude performs |
| Modify a task's due date | Tool | Modifying is an action |
| A task's record | Resource | A record is data Claude accesses |
| An attached planning document | Resource | A document is data |
| A set "weekly review" interaction | Prompt | It is predefined for one specific task |

**Annotating the two tools.** Every MCP tool must declare both of two annotations, `readOnlyHint` and `destructiveHint`. The first conveys that a tool only reads data. The second conveys that a tool can modify or delete data. The search tool only reads, which is the behavior `readOnlyHint` describes, while the due-date tool changes data, which is the behavior `destructiveHint` describes. Each of the two tools still has to declare both annotations, not just the one that matches its behavior. Claude and users read these hints to understand what actions a tool can take.